# Approval, agreement and policy in customer-owned storage

A working bucket isn't enough to attach customer-owned storage, the Enterprise Frontier Safeguards (EFS, beta) feature that keeps a workspace's Sealed Safety Data in your own cloud account. Several Admin API error codes, read from `error.details.error_code`, concern what the organization is allowed to do.

Most of them follow from one requirement: EFS needs Anthropic Human Review off. An attach alone doesn't switch it off in the Admin API, so while it is on the request fails with `human_review_on_with_external_storage` unless it also sets `inference_data_privacy.human_review` to type `disabled`. After a successful request, the switch can take up to 2 hours, during which Anthropic's review team might still review the workspace's data.

Disabling review needs Anthropic's approval, and an organization without it receives `approval_required`. Approval can also be limited to specific workspaces. Such an approval doesn't stretch to a new workspace, so a Create Workspace request with a bucket attached can return `grant_required` and create nothing. An organization with Legacy Zero Data Retention (ZDR) then contacts its Anthropic account team. Any other organization creates the workspace without a bucket, asks the account team to have it approved, and attaches the bucket afterward.

An existing agreement adds a step. For an organization with a Business Associate Agreement (BAA), attach and Create Workspace requests can return `baa_confirmation_required`. The remedy is to turn on EFS in the Claude Console and select the checkbox about protected health information.

The organization's own policy can push in either direction. An attach that policy refuses, for example because it requires Anthropic Human Review, fails with `workspace_policy_violation`. A policy for new workspaces can also require customer-owned storage for every new workspace that keeps Sealed Safety Data.